When all Claude API requests from a Go client fail after a move to Anthropic Go SDK v2, check whether the client was built with two credential options. The constructor cannot report the conflict, as it returns no error, so each request carries it. The options that conflict are any two of `option.WithAPIKey`, `option.WithAuthToken`, `option.WithConfig`, `option.WithProfile` and `option.WithFederationTokenProvider`. Keep just one of them in the call to `anthropic.NewClient`:

```go
client := anthropic.NewClient(option.WithAPIKey(apiKey))
```